Seeing a **Managed Agents** label after grouping the Claude Console's **Usage** page by **API key** means you are looking at usage of the service account that Anthropic creates in each workspace running Claude Managed Agents (beta) sessions. To select the same account in the page's **Account** filter, look for its ID, which has the form `svac_...`, because the filter lists it that way.